# Code Review: A `toolPolicy` for a Managed MCP Server in Claude Desktop on 3P

`managedMcpServers` ("Managed MCP servers", since version 1.2581.0) is the array of objects through which an organization pushes MCP servers to users of Claude Desktop on 3P (third-party mode). A server can be remote (HTTP/SSE) or local (a stdio command). Each entry's `toolPolicy` maps tool names to `allow`, `ask`, or `blocked`.

The submitted entry is for a server that the app connects to. Its connection fields are omitted, and the tool names belong to an example ticket server.

```json
{
  "name": "tickets",
  "toolPolicy": {
    "*": "blocked",
    "read_*": "allow",
    "delete_*": "blocked",
    "delete_draft": "allow",
    "update_ticket": "ask"
  }
}
```

**`read_*` will not open anything.** Wildcards are valid in names, but only an exact name takes priority in third-party mode. Between two patterns the strictest applies, so `"*": "blocked"` wins. Blocking by default calls for exact `allow` names.

**`delete_draft` stays removed.** An exact name does not override a `blocked` name like `delete_*`, and `blocked` removes the tool.

**`update_ticket` is fine, with a caveat.** Under `ask`, every call needs approval, and a scheduled task in the Claude tab skips unapproved calls after two hours.

Suggested revision:

```json
{
  "name": "tickets",
  "toolPolicy": {
    "*": "blocked",
    "read_ticket": "allow",
    "update_ticket": "ask"
  }
}
```

**Limits of `allow`.** It pre-approves the tool except in Code, and Auto mode's safety check still applies. If this pattern is reused for GitHub or Microsoft 365, note that GitHub tools that cannot be undone, and Microsoft 365 tools that send or schedule, need an exact name set in MDM or the Admin Console.